**Two brands, sixty employees, no mass logo upload**

Renée manages internal tools for a hospitality group that runs a hotel brand and a restaurant brand. She drafted an email asking all sixty employees to upload logos and color files before using Claude Design, and she wondered how to keep the two brands apart.

The email is unnecessary. Team members don't each need to upload brand assets. A design system holds the brand, typography, color palette, and component patterns for Claude Design, and once an Owner or Primary Owner sets one as the default, it's preselected when people start a new design. Staff just start creating.

The second brand is covered as well. An organization on a Team or Enterprise plan can have multiple design systems, for example for different brands or sub-teams, so the hotel and restaurant can each have their own.